An organization using Claude Platform on AWS cannot put a monthly spending cap on its default workspace, the built-in workspace present in every organization. The same restriction holds on Claude Models on Google Cloud (Anthropic managed). Teams planning cost controls on either platform should account for this gap: the feature missing for the default workspace there is the workspace spend limit.